**Q: We rebuild our self-hosted Claude Managed Agents cluster from scratch fairly often. Can I just generate a new encryption key each time?**

Not if you want to keep the credentials already in your database. The key, `store.credentials_encryption_key`, encrypts the credentials that a self-hosted Claude Managed Agents server stores in PostgreSQL. If you lose your only copy or overwrite it, you lose every credential that it encrypted, so keep the existing key across rebuilds.

Kubernetes adds one more rule. The Secret that holds the server's keys must contain an entry named `CMA_STORE__CREDENTIALS_ENCRYPTION_KEY`. An empty entry satisfies that rule, but the entry itself has to be present. The key is an environment-only setting, so it never goes in the YAML settings file.